**A proofreader that cannot edit**

Technical writer Anneliese wants a Claude Agent SDK application to flag outdated passages in her product manuals. She does not want it rewriting them. So far her only safeguard is a line in the prompt that says "do not change any files," and she would like something firmer than a request.

Tool restrictions on a subagent provide that. A subagent is a separate agent instance that the main agent spawns for a focused subtask, and it can be limited to specific tools, which reduces the risk of unintended actions. A `doc-reviewer` subagent that has only Read and Grep can analyze documentation files but never accidentally modify them.

The TypeScript entry in the `query()` options looks like this:

```typescript
agents: {
  "doc-reviewer": {
    description: "Reviews documentation for outdated or unclear passages.",
    prompt: "You are a documentation reviewer. Report problems clearly.",
    tools: ["Read", "Grep"]
  }
}
```